**Decision guide: matching a need to the Planday integration for Claude**

Users of the early-access Planday integration ask Claude for things in natural conversation, and the integration provides 12 tools for the work. This guide starts from the need and points to the relevant part of the tool set.

**If the question is about time off,** absence is covered by `list_absence_accounts` and `list_absence_policies`.

**If the question is about working-time rules,** the two tools are `list_working_time_rules` and `get_working_time_rule`.

**If the question is about staff,** lookups are served by `list_employees` and `list_departments`.

**If one shift needs handling,** users can draft, assign and publish shifts individually.

**If the whole of next week needs coordinating,** users can ask Claude to factor in upcoming events and help put that week's schedule together.

The choice between the last two depends on scope. A single gap in the schedule suits the shift-by-shift route, while planning around upcoming events suits the request for help with the week.

To check whether a need has a matching tool name, consult the complete list in alphabetical order:

- `approve_shift_swap`
- `assign_shift`
- `create_draft_shift`
- `get_working_time_rule`
- `list_absence_accounts`
- `list_absence_policies`
- `list_departments`
- `list_employees`
- `list_shifts`
- `list_working_time_rules`
- `profile`
- `publish_draft_shifts`

Six of the 12 belong to the absence, working-time and staff pairs named above. The remaining six are five shift tools and `profile`.